During code review at an events-listing company, a pull request adds 200 lines of backoff logic. Its author wants the nightly job, in which Claude checks thousands of venue schedules online, to survive searches that get held back for going too fast.

Those lines are unnecessary when the job runs on the Message Batches API, Claude Platform's way of processing many Messages requests asynchronously. The batch worker throttles the `web_search` server tool per organization so that concurrent processing doesn't exhaust the organization's web-search rate limit, and the batch then retries the throttled requests automatically. The developer has nothing to handle for them.

What the team may notice is a later finish, since very large web-search batches might take longer to complete. The automatic retry described here concerns throttled searches. A result of type `errored` still deserves a look: an `invalid_request_error` needs its body fixed, while a server error can be retried directly.